**Running agent tools on your machines while Anthropic runs the agent**

Suppose a Claude Managed Agents agent should execute its tools, keep its files, and make its outbound network connections from servers that you operate, while Anthropic remains responsible for running the agent. The beta feature for that split is called self-hosted sandboxes, and it replaces the Anthropic-managed cloud sandbox as the place where tools execute. If you want the whole Managed Agents service on your infrastructure rather than only the sandbox part, the option to look at is self-hosted Claude Managed Agents.